"You build something and then you check again: does this match what it's supposed to look like?" That is how Dominic Elm of StackBlitz described a review loop in which an agent inspects its own output, much as a developer checks work against a Figma file. The loop runs after a user picks an indexed design system and prompts for a build that uses the company's real typography, spacing and components. It is part of the design system agent in Bolt.